Congestion, fleet development and fleet utilization each have a pair of read-only tools that Claude can call for Kpler data, one name ending in `_series` and one in `_vessels`: `kpler_get_congestion_series` and `kpler_get_congestion_vessels`, `kpler_get_fleet_development_series` and `kpler_get_fleet_development_vessels`, `kpler_get_fleet_utilization_series` and `kpler_get_fleet_utilization_vessels`. Freight has `kpler_get_freight_fixtures` and `kpler_get_freight_metrics_series_alt`. These eight tools are part of the Kpler MCP connector in the Claude marketplace.